Maintenance crews at a manufacturing plant log machine faults in an internal PHP tool. Management wants Claude to condense each shift's log into a handover note, and the IT department has arranged access through Microsoft Foundry. The tool's developer wonders whether PHP needs hand-rolled requests for that.

It doesn't: Microsoft Foundry is one of the platforms that the Anthropic PHP SDK supports. The class is `Anthropic\Foundry\Client`, and it is created with its static constructor, `Anthropic\Foundry\Client::withCredentials()`. Each platform client in the SDK has its own way of being created, so a pattern copied from another platform's example, such as `new MantleClient(awsRegion: ...)` for Amazon Bedrock (`bedrock-mantle`), is no guide here.

The SDK runs on PHP 8.1.0 or higher and is installed with Composer:

```bash
composer require "anthropic-ai/sdk" "guzzlehttp/guzzle:^7"
```